One cell in a travel-booking startup's cost spreadsheet multiplies every model's input price by 0.1 to estimate what reused prompt text costs. After the team trials newer Claude models, the estimates for them come out too high.

The cell assumes a single rate for prompt cache reads, the charge for input served from the cache, but that rate depends on the model:

- **2.5% of base input price:** Claude Fable 5.2, Claude Mythos 5.2, Claude Fable 5.1, Claude Mythos 5.1
- **5%:** Claude Opus 5.6, Claude Opus 5.5, Claude Sonnet 5.6, Claude Sonnet 5.5
- **10%:** other models, such as Claude Opus 4.6

The fix is a multiplier per model. Claude Opus 4.6 reads at $0.50 per million tokens (10% of $5), Claude Opus 5.6 at $0.20 (5% of $4), Claude Sonnet 5.6 at $0.10 (5% of $2) and Claude Fable 5.2 at $0.20 (2.5% of $8).